"Multiple Fields at Once" is a pattern in the plugin-settings parsing reference of the plugin-dev toolkit that reads several frontmatter fields of a `.claude/plugin-name.local.md` file in one pass. A `while` loop splits each line of `FRONTMATTER`, the extracted YAML block, into `key` and `value`. `sed` strips surrounding quotes from the value, and a `case` statement assigns it to the matching variable.

```bash
while IFS=': ' read -r key value; do
  value=$(echo "$value" | sed 's/^"\(.*\)"$/\1/')

  case "$key" in
    enabled)
      ENABLED="$value"
      ;;
    mode)
      MODE="$value"
      ;;
    max_size)
      MAX_SIZE="$value"
      ;;
  esac
done <<< "$FRONTMATTER"
```